`TracingMiddleware` below is a class-based middleware for the Anthropic PHP SDK. It implements `Anthropic\Middleware`, and its `handle()` method takes a `Psr\Http\Message\RequestInterface` and the `$next` closure, then returns a `ResponseInterface`. This one adds a random `x-trace-id` header before forwarding the request. An instance is registered in the client's `middleware` request option.

```php
use Anthropic\Middleware;
use Psr\Http\Message\RequestInterface;
use Psr\Http\Message\ResponseInterface;

final class TracingMiddleware implements Middleware
{
    public function handle(RequestInterface $request, \Closure $next): ResponseInterface
    {
        return $next($request->withHeader('x-trace-id', bin2hex(random_bytes(8))));
    }
}

$client = new Client(requestOptions: ['middleware' => [new TracingMiddleware()]]);
```